"Do we have to paste tokens and certificates into the cluster ourselves?" asks a site reliability engineer at a music-lesson marketplace. The team is about to connect Claude to an MCP server on Kubernetes.

They are using MCP tunnels on Claude Platform (research preview, access by request), installed with the Anthropic Helm chart. The chart needs some way to authenticate to the Tunnels API, and it supports two.

The recommended way is programmatic access. The chart's setup component authenticates through Workload Identity Federation and then handles the token and certificates itself. The team's part is a federation rule scoped to `workspace:manage_tunnels`.

The alternative is manual provisioning, which skips programmatic access. There the team does supply the credentials by hand, taking the tunnel token from the Claude Console and generating the certificates themselves. The engineer who wants to avoid pasting secrets should pick programmatic access.